The Linux filesystem (`/home/`) is the better place for a project when you use Claude Code on WSL. If searches are slow or return incomplete results, check whether the project sits on the Windows filesystem (`/mnt/c/`) and, if possible, move it to the Linux side. Working across file systems on WSL brings disk read performance penalties, which may reduce the matches Claude Code finds.